**Sending, receiving or countering a takedown**

A user of Anthropic's Claude for Legal may need a takedown drafted under the Digital Millennium Copyright Act (DMCA), may have received one that needs triage, or may want a §512(g) counter-notice drafted. The same command, `/ip-legal:takedown`, serves each of these cases. It invokes the agent named DMCA Takedown, which is part of the `ip-legal` plugin.